A data engineer switches his coding sessions to Claude Sonnet 5.6 and notices that the running to-do list he relied on during long migrations no longer appears.

The cause is a change in Claude Code 2.1.268. The task-tracking tools, namely TaskCreate, TaskGet, TaskUpdate, TaskList and TodoWrite, are offered only on Claude 3.x, Opus 4.0–4.7, Sonnet 4.0–4.6 and Haiku 4.5. Sonnet 5.6 is not in that list, so Claude Code does not offer the tools there by default.

On any model outside the list, the environment variable `CLAUDE_CODE_ENABLE_TODO_TOOLS=1` enables them:

```bash
CLAUDE_CODE_ENABLE_TODO_TOOLS=1 claude
```

A teammate who stays on Sonnet 4.6 or Haiku 4.5 needs no variable, because those models are among the ones that get the tools.